LlamaParse, the document service that Claude can reach through a marketplace plugin, includes classification and splitting among its capabilities. Classification sorts documents into known types. Splitting divides the pages of a document into individual sections that are defined in advance. The LlamaParse listing in the Claude marketplace names these two alongside parsing, schema extraction, and indexed search.